**I run a small lab group, and I've sat through plenty of vendor webinars that were nothing but executives talking. I assumed Anthropic's "Claude for Life Sciences" webinar was the same, all panel and no product. Am I wrong?**

You are, on that point. The on-demand webinar "Claude for Life Sciences: Accelerating Discovery from Hypothesis to Breakthrough" does have industry speakers, but it also includes live demonstrations of Claude. Three capabilities are shown: hypothesis generation, protocol optimization and bioinformatics analysis. Anthropic says viewers will see Claude's specialized life sciences capabilities in action, addressing actual challenges that research teams across the industry face.